The `configurations` array in `.claude/launch.json` lists the preview servers that the Claude Desktop Code tab can run for a project. It can hold several entries, so different servers run from the same project. Each entry's `name` is a unique identifier for that server.

```json
{
  "version": "0.0.1",
  "configurations": [
    { "name": "frontend", "runtimeExecutable": "npm", "runtimeArgs": ["run", "dev"], "port": 3000 },
    { "name": "api", "program": "server.js", "port": 8080 }
  ]
}
```